**One fault left after the rewrite**

Nadia's plant-nursery app uses Claude on Claude Platform to write order-ready notifications. She used to fix every reply by hand. After revising the prompt, the formatting and length are right, but some messages still add watering tips she doesn't want.

The same method applies before and after a revision: when Claude's reply needs fixing before the app can use it, look for the question the prompt left unanswered, and answer it in the prompt. If a fault survives, another question is still open.

Here a newcomer would ask, "Should the message give care advice?" Nadia's prompt never says. She adds a constraint, an instruction about what the reply must leave out:

```
Don't give plant care advice, because a care card comes with each order.
```

Then she sends several orders through again and rereads the raw replies.